**The props of `Raster` in a Claude Code mod**

`Raster`, the colored character grid that a Claude Code mod draws in the terminal, takes `key`, `columns`, `rows`, and `cells`. The `cells` prop is a packed string. In this JavaScript, `cellsOf` is a helper defined in the mod's own code that packs rows of `[character, color]` pairs into that string:

```javascript
const DEFAULT_COLOR = 0x01000000
function cellsOf(rows) {
  const numbers = rows.flat().flatMap(([char, color]) => [char.codePointAt(0), color, DEFAULT_COLOR])
  return new Uint8Array(Uint32Array.from(numbers).buffer).toBase64()
}

Raster({
  key: 'grid',
  columns: 3,
  rows: 2,
  cells: cellsOf([
    [['█', 0x2e7d32], ['█', 0xf9a825], ['█', 0xc62828]],
    [['█', 0x2e7d32], ['█', 0x2e7d32], ['█', 0xf9a825]],
  ]),
})
```